The last published version of a plugin is what its listing in Anthropic's directory keeps serving until a newer version is published. That holds when a new version doesn't pass the directory's checks, and also when it is held for a reviewer, meaning an Anthropic reviewer must clear it before it can go live. A failed security scan on a new version has a wider effect: later versions wait too, until an Anthropic reviewer clears the plugin.